**Q: Which part of Lyft's business runs on Claude?**

Customer support. Lyft uses the Claude Platform to power its AI assistant, which handles support interactions for both riders and drivers. Anthropic's customer case study lists Lyft as a large transportation company located in North America and describes it as a global mobility platform across six continents and thousands of cities. The support conversations at Lyft range from simple fare questions to complex issues. The support team is also one of the only teams at Lyft that interfaces directly with customers, so its work matters to the company's mission of serving and connecting riders and drivers.